Before registering any channels, a nonprofit food bank's developer needs the identifier that Slack uses for the organization's workspace, and would rather fetch it than ask a colleague.

The Claude Tag API, a beta for Claude Enterprise organizations that manages Claude's settings in Slack, lists connected workspaces. In Python:

```python
import anthropic

client = anthropic.Anthropic()

workspaces = client.beta.organization.claude_tag.slack_workspaces.list()

for workspace in workspaces:
    print(f"{workspace.id}: {workspace.slack.workspace_id}")
```

The client reads the Enterprise Admin API key from `ANTHROPIC_API_KEY`, and the loop fetches further pages as needed, so no paging code is required.

Each result has type `slack_workspace` and carries two identifiers. `workspace.slack.workspace_id`, such as `T01ABCD2EFG`, is Slack's own ID and the one the developer wants. `workspace.id` starts with `slws_` and is the API's ID for that workspace.